Neither an email nor a status label is a dependable warning that your own bucket has failed under Claude Platform's Enterprise Frontier Safeguards (EFS) beta. A failure matters because data from failed writes can be lost, and your Anthropic account team should hear about one as early as possible. The signal to track is the arrival of new objects in the folder that receives Sealed Safety Data, `slab/`.